Leila is a technical writer who is new to the shell. When Claude Code asked permission to run a command, she used to press `Ctrl+E` and read an explanation before approving. After updating, the key press no longer brings up the explanation, and she has been editing `~/.claude.json` to get it back.

The feature is gone. Claude Code removed the `Ctrl+E` command explanation on shell permission prompts in v2.1.257. The setting tied to it, `permissionExplainerEnabled`, was removed in the same version. It was a global config key, one of the short group that Claude Code keeps in `~/.claude.json` instead of a `settings.json` file.

On v2.1.257 and later, Leila has no such setting to switch on, so editing that entry will not restore the explanation. She can take the `permissionExplainerEnabled` line out of `~/.claude.json`.